A developer at a ski-resort booking company is drafting a design for nightly Claude spending reports and has penciled in two endpoints remembered from a previous project: `/v1/organizations/usage_report/messages` and `/v1/organizations/cost_report`. The company's trip-advice assistant runs on Claude Platform on AWS.

The draft needs a different API. Those endpoints belong to the Usage and Cost API, a legacy API supported for Claude Console organizations. Organizations on Claude Platform on AWS should use the Usage and Cost Analytics API in its place, for usage reports and cost reports alike. That API is in beta, which is worth recording in the design. It also reports usage and cost with more grouping and filtering dimensions than the legacy API, and it is the API recommended for new integrations.